Where should the commands actually execute? Two engineers at a school-bus routing company disagree. One wants a prototype with no machines to look after, and the other expects the assistant to eventually run on the company's own servers.

Claude Managed Agents (beta) supports both through the environment, the configuration for where sessions run. An environment is either an Anthropic-managed cloud sandbox or a self-hosted sandbox on the developer's own infrastructure.

The quickstart takes the cloud route, selected with `"type": "cloud"` in the Python SDK:

```python
from anthropic import Anthropic

client = Anthropic()

environment = client.beta.environments.create(
    name="quickstart-env",
    config={
        "type": "cloud",
        "networking": {"type": "limited", "allow_package_managers": True},
    },
)
```

That suits the prototype. This example lists no `allowed_hosts`, so web search and web fetch would return nothing in it. For the second engineer's goal of running the agent's tools on company infrastructure, the alternative is a self-hosted sandbox.